Priya runs a tutoring app built on the Claude API. Every call leaves under her company's credentials, and she wants each request to carry an identifier for the student it serves. The Claude API handles this with user profiles, which are records that represent a platform's end customers.

She registers a customer with the Create User Profile endpoint, `POST /v1/user_profiles`. The response is a user profile, and its `id` looks like this:

```json
"id": "uprof_011CZkZCu8hGbp5mYRQgUmz9"
```

That `id` is the value to send on the requests her platform makes for that customer. It is different from the platform's own reference for the person, such as `"user_12345"`, which she can supply as `reference_id` inside `external_user_details`. Priya saves the returned `uprof_` value beside the student's row in her database.